A sales trainer named Owen has four pages of notes and an old, overcrowded deck in the company's branded template. He needs a clean presentation by morning and dreads building slides one at a time and fixing mismatched titles by hand.

Claude for PowerPoint handles this from a sidebar inside Microsoft PowerPoint. Through conversation, it drafts, edits and restructures presentations while keeping the existing template and brand styling intact.

Owen can have his notes, an outline or a document turned into a first-draft deck. For the old slides, Claude can shorten bullets, add speaker notes or adjust the tone for his audience. It can reorder sections, split dense slides and merge overlapping ones, then apply consistent titles, bullet styles and layouts across the deck. If he is unsure how to show a point, Claude can suggest which layout or chart type fits best.